**Our web tier gives up long before the Claude client does. What limit is the Java SDK using, and can I shorten it once at startup?**

For non-streaming requests, the Anthropic Java SDK times out after 10 minutes by default. To replace that value for all method calls, set `timeout` on the client builder:

```java
import com.anthropic.client.AnthropicClient;
import com.anthropic.client.okhttp.AnthropicOkHttpClient;
import java.time.Duration;

AnthropicClient client = AnthropicOkHttpClient.builder()
    .fromEnv()
    .timeout(Duration.ofSeconds(30))
    .build();
```

Every call made through this client now defaults to 30 seconds. Watch out if the same client also streams responses, because a timeout for the whole request ends any stream that runs longer than that. A single call can get its own value through a `RequestOptions` argument.